**How to follow the Nevis roadmap for adopting AI**

Anthropic's case study of Nevis, an AI platform for wealth management built on Claude, presents the company's progression from back-office automation toward client-facing applications as a practical roadmap for firms adopting AI. The steps below are drawn from what Nevis did and what it plans.

**Start in the back office.** Nevis began there. Manual work is what its customers want removed: Dave Breslin, Executive Vice President at GC Wealth, said his firm expects Nevis to eliminate thousands of hours of it, so that advisors spend more time with clients and less on routine operational tasks.

**Pick an integration route for each job.** Nevis took two. Its meeting intelligence products use Pydantic AI, which made integration straightforward. Its search and document analysis features work directly with the Anthropic API through the Python module. Claude was powering real operations within days.

**Use the tools on your own work.** Nevis applies Claude Code to rapid code generation, refactoring and first-pass reviews of PRs (pull requests). Claude models also support its internal meeting intelligence, product spec drafting, customer call preparation and RAG-based search (retrieval-augmented generation) across documentation and customer call notes.

**Extend access beyond developers.** With quasi-no-code tools like n8n, Nevis gives its operations team the same Claude APIs that its developers use.

**Move to the middle office.** Nevis has reached this stage, in which advisors and relationship managers interact with AI-powered tools for internal purposes.

**Approach end clients last.** This step lay ahead at the time of the case study. Nevis plans to bring AI closer to end clients and may soon expose end consumers to AI-powered experiences directly.